**If I redact an old memory version, doesn't the whole record vanish? I'd hate to lose track of who changed what.**

The record survives. In Claude Managed Agents memory stores (public beta), a memory version is the `memver_...` snapshot saved for each change, and redacting one removes what it said while keeping the audit trail. Exactly four fields are cleared:

- `content`
- `content_sha256`
- `content_size_bytes`
- `path`

All other fields remain, including the actor who made the change and the timestamps. The version also gains `redacted_at` and `redacted_by`. Since `path` is among the cleared fields, a redacted version no longer shows which file path the memory had.